Three jobs in know-your-customer (KYC) work are covered by a single plugin on the Claude marketplace: parsing onboarding documents, running the rules engine, and flagging gaps. The plugin that does them is called KYC Screener. Its listing is found at claude.com/marketplace/plugins/kyc-screener, where an "Add to Claude" link appears beneath the plugin's name and its short description.